Leila's legal research tool sends long prompts to the Claude API. She recently added caching and wants to see whether it is working and how close her input traffic comes to the ceiling.

One chart on the Claude Console Usage page (platform.claude.com/usage) puts these together: "Rate Limit Use + Caching - Input Tokens". It displays the hourly maximum number of uncached input tokens per minute (ITPM). Alongside that, it shows the cache rate, which is the percentage of input tokens read from the cache, and the current ITPM rate limit. The plotted figure is each hour's maximum and counts uncached tokens only. Leila picks her model from the dropdown in the rate limit use section's upper left corner, compares the hourly peaks with the limit, and reads the cache rate. She needs the Developer, Billing, or Admin role.